Ticket sales for a Friday show feel slow, and a box office manager wonders how an assistant could help her act without changing anything behind her back. The merchant portal in ACME Tickets, the entertainment demo in the anthropics/commerce-agents repository, models this job. It shows each event's pacing, which is how its sell-through compares with comparable events. It stages three kinds of change: hold releases, price moves and promotions. A staged change appears on a preview card, and the portal applies it from that card to the seats the storefront sells, since both sides share one ticketing engine. One sample portal prompt shows the pattern: "Release sixty of the promoter-hold seats on the Upper Terrace so they're on sale for the final stretch. Show me the release before it goes live."